A student who wants to show someone else that they completed Claude Academy's "AI Fluency for students" course can do so with a verifiable link. The link points to the course's completion badge, which is earned by passing the final quiz. Both actions, seeing the badge and sharing the link, are available from the learner's account, where the badge is added.